The platform group behind a yoga-studio scheduling assistant has standardized on `EdDSA` signatures for service tokens. A developer plans to reuse that default for the token that identifies their app to `auth.claude.com`.

He needs a different algorithm for this token. Claude Platform OAuth (in beta, so rules can change) accepts a client assertion, the JWT that the identity provider signs for the app, only with one of nine algorithms. The list is the same as in the Workload Identity Federation (WIF) reference:

```text
RS256  RS384  RS512
ES256  ES384  ES512
PS256  PS384  PS512
```

`auth.claude.com` rejects anything outside that list, which rules out `EdDSA`. Falling back to a shared-secret signature won't work, since the HMAC algorithms `HS256`, `HS384` and `HS512` are rejected, and so is an unsigned token with `none`.